An MCP (Model Context Protocol) client that polls, updates or cancels an asynchronous task over Streamable HTTP puts the task ID in two places: the JSON-RPC body and an HTTP header. SEP-2663 (Tasks Extension, created 2026-04-27, Final, with later protocol changes not reflected in it) makes the header copy mandatory for `tasks/get`, `tasks/update` and `tasks/cancel`. For this body:

```json
{
  "jsonrpc": "2.0",
  "id": 3,
  "method": "tasks/get",
  "params": { "taskId": "786512e2-9e0d-44bd-8f29-789f320fe840" }
}
```

the `taskId` value goes into the `Mcp-Name` header, and the method name `tasks/get` goes into `Mcp-Method`, following SEP-2243.